**Q: I've been running prospecting, outreach and CRM logging as three separate requests to Claude. Does the Small Business plugin have a single command for the whole chain?**

Yes, `/grow-pipeline` does it in one ask. It finds new prospects, writes outreach in your voice, and logs every touch in your CRM. To do that it runs three of the plugin's skills: `lead-finder`, `outreach-composer` and `crm-autopilot`.

Skills in this plugin that run other skills do so in sequence and ask for your decision between steps, so you stay involved as the job moves along. The plugin is available on Pro, Max, Ultra, Team, and Enterprise plans.